The logs of a genealogy research helper on Claude Fable 5.1 blame one thing for lost reasoning, yet its developer remembers writing at least three pieces of code that touch old messages. He wonders why the other two never show up.

Preserved thinking on the Claude API ties each `thinking` block to the `system` prompt, `tools` and messages that preceded it. When one request carries several edits to that already-sent prefix, the API reports only the earliest. The diagnosis header names the cause of the first failing block, and the kind reads `multiple`. The response does not itemize the rest.

For the full list, he runs the migration workflow's `prefix_diff.py` on the conversation's first-break pair, the two requests where the break first appears. The script prints one line for every edit, including those that the header left unnamed.